**A plain `Exception` where `ResultError` was expected**

A Python application that receives a plain `Exception` after the Claude Code CLI reports an error result and exits may be running an older release of the Claude Agent SDK. Earlier releases raised that failure as a generic `Exception`, while later ones use the dedicated `ResultError` class. Checking the installed package version settles it: the plain `Exception` behavior belonged to `claude-agent-sdk` versions before 0.2.140.